A purchase order, a receipt and an invoice are the three items compared in one check that SOX testing of procure-to-pay controls calls for. This comparison is called the three-way match. Confirming it is a step in the Procure to Pay template of the sox-testing skill, part of the finance plugin in Anthropic's knowledge-work-plugins GitHub repository, where it follows the step that verifies purchase order approval and authorization limits. The skill assists with SOX compliance workflows but does not provide audit or legal advice.